**When `gh pr review` prints nothing during the claude-cookbooks review-pr command, I assume the post failed and Claude should try again?**

No, silence there means it worked. The `review-pr` slash command in anthropics/claude-cookbooks carries a note marked Important stating that `gh pr review`, the GitHub CLI command that submits the review, produces no output on success. For that reason the command tells Claude to run it a single time. Its wording is: "Only run this command once - do not retry if there is no output, as that indicates success." An empty result should therefore be read as a posted review.